**Q: Does every field from clinical-note-extract come back with presence, temporality and experiencer filled in? I figured all three were always there.**

A: They are not. In the clinical-note-extract skill from Anthropic's anthropics/healthcare repository, these three assertion axes describe a finding: `presence` (present, absent or possible), `temporality` (current, historical or hypothetical) and `experiencer` (patient, family_member or other). They are assigned only when the schema marks the field `finding: true`, and the assignment follows `references/assertion-classes.md`. Even for such a field, Claude is to set only the axes that the note moves off their default. For any field not marked `finding: true`, the three axes are omitted from the entry.